An accurate token count for a prompt that is moving off Claude Haiku 4.5 comes from counting it again on the new model. No single multiplier is exact for every prompt: a classification prompt and an extraction prompt hold different content, and content determines how much each one grows. The figure of about 30 percent more tokens, given for Claude Haiku 5.5 and its newer tokenizer, indicates the general size of the change and does not replace the recount.